A harbor tour operator has a Claude-made tile on his iPhone that pulls conditions from a website. He notices that the numbers don't change minute by minute, and overnight they seem to sit still for even longer.

The timing comes from the operating system. For custom widgets made with Claude for iOS, which are in beta on the Pro, Max, and Ultra plans, iOS decides when a widget loads new data. For a widget he looks at often, he can expect new data every 15 to 60 minutes. It may take longer at certain times of day, for example at night.

That pace suits a general glance at the day ahead. For a decision that depends on the last few minutes, he should assume the widget's data may be older than that.